**Five mistaken beliefs about async tools on the Claude Messages API**

With async tools, an application answers a slow call immediately with a `"running"` `tool_result` and delivers the outcome afterward as a late result. Claude can call a declared `wait` tool when it has nothing more to do or say until a result arrives.

*"If the API accepts it, it's fine."* Two accepted inputs can still cause trouble. The first is a `completed` result that has no `content`: the request succeeds, yet Claude might call `wait` for more output. Give the final result a short sentence.

*"Every response belongs in `messages`."* This is the second case. A response that ends the turn can have a `content` with zero blocks. The API tolerates that empty response followed by a late result, but Claude might call `wait` next and leave the result unreported. A loop that stores responses should test for emptiness and omit such a response.

*"Claude ended its turn mid-call, so something broke."* Nothing did. Claude may stop to tell the user how one call turned out while a second is still going, or to reply to the user. That is normal conversation, and the work continues.

*"A `user` message after Claude's question is the answer."* Late results travel in a message with the `user` role, but your code wrote it, not the person. If Claude ended its turn by asking whether to drop a table, the message that delivers a late result is not consent. Claude's response to it can call tools or end the turn again, so your approval logic must not count it.

*"More progress updates cost nothing."* Each update takes a request and a response from Claude. Gather whatever output arrived since the last request and send it as a single `tool_result` block.